**Q: I'm comparing my binder's hydrophobicity score and contact area with real drugs. What did the binder-gauntlet back-tests compute for those two?**

For hydrophobicity from sequence, the back-tests use GRAVY, the mean Kyte–Doolittle hydropathy. It runs from −0.90 to 0.04 across all 24 public reference proteins, and from −0.77 to −0.11 across the 16 marketed or clinical ones. Contact area is the surface buried in the interface on the binder side, which needs a complex structure, so fewer proteins count: 572 to 1,744 Å² for the 15 references that have one, and 590 to 1,744 Å² for the 9 marketed or clinical references among them. Reference areas come from experimental structures, whereas a design's come from a predicted complex.